`anthropic.APIStatusError` catches error events, the errors that the Claude API sends inside a started stream, in the Python SDK. The pattern wraps the `client.messages.stream(...)` block in `try`, tests `e.type` for the case to handle, and re-raises anything else. Here an `overloaded_error` prints `e.api_message`. The example needs the latest SDK version:

```python
client = anthropic.Anthropic()

try:
    with client.messages.stream(
        model="claude-opus-5-6",
        max_tokens=1024,
        messages=[{"role": "user", "content": "Hello, Claude"}],
    ) as stream:
        for text in stream.text_stream:
            print(text, end="", flush=True)
except anthropic.APIStatusError as e:
    if e.type == "overloaded_error":
        print("\nOverloaded:", e.api_message)
    else:
        raise
```